**Delegation in Claude Code before you define any subagent**

In an interactive Claude Code session, Claude can hand work to another agent even if you have never written a subagent definition. The agents it reaches for are registered by default, follow the parent conversation's permission rules, and in most cases have a restricted set of tools. These are the built-in subagents: Explore, Plan, general-purpose, and helpers such as `claude`, `statusline-setup`, `claude-code-guide`, and `web-fetch`. Claude uses them on its own when they fit the task.